**Does Picsart Media Studio list any tools with names about analyzing, describing, or checking things, rather than applying styles?**

Several. Among the tools listed for Picsart Media Studio, the Claude marketplace plugin that turns plain-language requests into editable video and image scenes, you will find these six:

- `picsart_media_analyze_audio`
- `picsart_media_describe_video`
- `picsart_media_describe_scene_template`
- `picsart_media_contact_sheet`
- `picsart_media_diff_layouts`
- `picsart_media_layout_lint`

Two use "describe," one for video and one for scene templates, and two refer to layouts. They share the `picsart_media_` prefix with the rest of the listed tools. Only the names are given in the listing; inputs and outputs for each tool aren't spelled out there.